On the shop floor, a receiving clerk keys a part as `4471B`. The ERP lists it as `PN-4471-B`, and he wonders whether the two will be recognized as the same item when the plant's data is joined.

They can be, under one condition. The data-consolidate skill in the Claude for Manufacturing plugin cleans keys with a five-rung normalization ladder: trim, case, punctuation, leading zeros, revision suffix. A missing part prefix belongs to rung 3 only where exactly one part on the dataset's `parts` tab matches once its prefix is dropped. If two parts would both match his entry, or if none would, rung 3 does not cover the missing prefix. When the condition holds, the ladder states which prefix it used, so the clerk can see how the match was reached.